**Why are my Claude Code results mediocre when I give it one-line requests?**

*I figured the point was that I could type a short sentence and it would work out the rest.*

Claude Code works best as an effort multiplier: the more context and structure you provide, the better the results you get. A bare one-line request gives it little to multiply. You supply context by pointing Claude at the files relevant to your feature and asking it to read them. You supply structure by following a staged workflow, such as planning first (context, then a plan with no code yet, then implementation) or test-driven development (context, test cases, tests, then code that passes them).